Does an organization need access to Claude Managed Agents before it can manage Claude Platform resources in Terraform? Only if the configuration declares Managed Agents resources, for example an agent or an environment. Two other requirements hold for every configuration: the `ant` CLI must be installed, and Terraform must be version 1.11 or newer. These three items are the requirements of the Anthropic Terraform provider, which is in beta.